**`RULE_REVIEWS.json` and `RULE_REVIEWS.md`**

`RULE_REVIEWS.json` and `RULE_REVIEWS.md` are the two files that hold verdicts from the rule review deck of the code-modernization plugin for Claude Code. The JSON file lives at `analysis/<system>/RULE_REVIEWS.json`, and the Markdown file is the readable version, with these columns:

```
Rule | Verdict | When | Title | Note
```

Recording a verdict never edits `BUSINESS_RULES.md`, the agent-written file that contains the rules themselves.